**Q: Shell script, one Claude Code run, need the answer plus what it cost in machine-readable form. How?**

Invoke `claude -p`, the non-interactive way to run Claude Code, and set the output format to JSON:

```bash
claude -p --output-format json "summarize this repository"
```

`--output-format` takes `json` or `stream-json` for this purpose. The structured JSON covers the run's result, session ID, usage, and cost. To extract just the answer from `json` output, pipe it through `jq -r '.result'`. The session ID is worth keeping too, since passing it to `claude -p --resume` lets a script send a follow-up prompt to that session.